**Getting onto the new version after IT installs it mid-session**

Every time IT pushes a new Claude Desktop version during working hours, Helen at the help desk emails the analysts to explain how to get onto it. Claude Desktop offers its own prompt for this. In a third-party (3P) deployment where the organization installs versions with its own tools and `disableAutoUpdates` is set, an app that is already open finds the newer version on the device and shows **Relaunch to update** in the sidebar. Clicking it moves the person to the newer version.

The analysts on Linux see the same prompt: the open app shows **Relaunch to update** after `apt` installs the newer version. On Windows, the prompt appears for installs from the `.msix` package. Helen's email shrinks to one line that tells people to look in the sidebar and click.